**Q: A teammate only needs to look around in our Claude workspace on Google Cloud, never run prompts. Which role fits?**

Grant `roles/claude.viewer` (Claude Viewer), the read-only predefined IAM role for Claude Models on Google Cloud (Anthropic managed). It holds every `get` and `list` permission on workspace resources, such as `models.list`, `files.get` and `messageBatches.get`.

A Viewer can't send messages, because that needs `messages.create`. It can't count tokens either, because that needs `messages.countTokens`. Neither permission is in the role, so a caller with only this role receives an HTTP 403 error on those routes.

Read-only access is still broad. Since `files.get` covers file content and `messageBatches.get` covers batch results, your teammate will be able to download both, in addition to seeing listings and metadata.